A user who registered through your Claude sign-in button last month may be unable to use it today. They might have deleted their Claude account, which ends their ability to sign in with Claude, and Anthropic won't tell your app that it happened; you choose how to handle the account that remains in your product. They might also belong to a Claude Enterprise organization where some people can't use this sign-in, whatever method they registered with. To keep accounts reachable, apps built on the Sign in with Claude beta should offer each account a second login method.